# Console-hosted configuration in Claude Desktop on 3P

Claude Desktop on third-party (3P) is the deployment of Claude Desktop that connects to an organization's own inference provider. Its settings are a documented set of configuration keys. An organization can place those keys on each device, or it can keep them in the Enterprise Admin Console, which Anthropic hosts as part of the organization's settings on claude.ai.

With the Enterprise Admin Console, administrators edit the configuration in a browser. They don't have to build a mobile device management (MDM) profile, and they don't have to run a bootstrap server, which is a server that devices point to in order to fetch their configuration. The editing happens in **Organization settings** on claude.ai, in the **Desktop 3P** section. Every field there sets one of the documented configuration keys.

Some keys are outside an administrator's reach in the console. Anthropic fills them in from the organization's settings, and the console can't set them. The organization's name is one example.

Delivery works by download. Each user signs in with a work account, and the app fetches the settings that apply to that user. The download comes from `api.anthropic.com` and is repeated at every launch, not only on first sign-in. The order of events matters: Claude Desktop can't connect to the inference provider until the download has succeeded. A console-configured device therefore depends on two connections in sequence, first to `api.anthropic.com` for the configuration and then to the provider for inference.